Where the content lives decides which of two 2025 Claude API features applies. For a file that a developer uploads and then refers to, either in the Messages API or in the code execution tool, the feature was the Files API, in beta from May 22, 2025. For an image or PDF reachable by URL, base64 encoding stopped being necessary on February 27, 2025, when the Messages API added URL source blocks.